**KV cache representations in Claude prompt caching**

KV (key-value) cache representations and cryptographic hashes of cached content are what prompt caching on the Claude API keeps between requests. Both are held in memory only and are not stored at rest. A standard entry has a minimum lifetime of 5 minutes, and an extended entry has a minimum lifetime of 1 hour. Once that lifetime ends, the entry is deleted promptly, though not immediately.